`bedrock-mantle` is an Amazon Bedrock endpoint with its own list of supported models. An application that calls it and wants Claude Opus 5.6 should look at that list first. When Claude Opus 5.6 is absent, the application calls `bedrock-runtime` (the `InvokeModel` and `Converse` APIs) instead. A change of endpoint should come only after confirming support for the features that the application uses, such as token counting.